**Numbered references that reveal document and pages**

A user reading an answer hovers over a small number in the text, or clicks it, and sees the exact document and pages behind that statement. The developer builds this display, linking each numbered reference to its citation details. The underlying data comes from Claude's citations feature, enabled on the documents sent to Claude, such as on Google Cloud's Vertex AI.